# Decision Guide: Choosing Zoom Credentials Handling by App Type

The `zoom-oauth` skill in the partner-built Zoom plugin (`anthropics/knowledge-work-plugins`) ties several authentication choices to what kind of app is being built. Three questions cover the cases below.

**Is the app a chatbot that only performs message operations?** If so, Client Authorization fits; the skill reserves that flow for chatbot message operations only. The app sends `POST https://zoom.us/oauth/token?grant_type=client_credentials` with `Authorization: Basic {Base64(ClientID:ClientSecret)}`. The bearer token it receives has scope `imchat:bot`, `expires_in` of 3600, and `api_url` set to `https://api.zoom.us`.

**Does the app run on a device without a browser?** Device Authorization is meant for that case. Plan its renewal exactly as in User Authorization, through the `refresh_token` grant. Should the refresh token expire, the app goes back to Step 1 of the device flow and asks Zoom for a new device code.

**Can the client keep a secret?** A public client cannot store secrets securely, and PKCE (Proof Key for Code Exchange) is designed for it. The skill's recommendations are:

| Client | PKCE | Reason |
|---|---|---|
| Mobile app | Yes | The client secret cannot be stored securely |
| Single page app | Yes | Users can see the JavaScript |
| Desktop app | Yes | The binary can be decompiled |
| Client-side Meeting SDK | Yes | It runs on the user's device |
| Backend server | Optional | It can keep secrets, though PKCE adds security |